`sorbet-runtime` is not among the dependencies of the Anthropic Ruby SDK, although the library does include comprehensive RBI definitions, the type files used by the Sorbet type checker. One consequence is that the SDK can't supply `T::Enum` instances. Its enums are "tagged symbols" instead, which are always primitive values at runtime.

```ruby
# :auto
puts(Anthropic::MessageCreateParams::ServiceTier::AUTO)
```